An advisor, a second model added alongside the Claude model doing the work, is listed with no saving in Anthropic's tests. On a coding benchmark the combination cost about 2.1 times as much as the model alone, and each attempt involved about 1.4 extra calls. The effect on quality depended on the task: coding showed a small gain that may be chance, while chart reading showed a loss.